The hands-on exercise in "Claude for Security Leaders: Cyber 101 Virtual Workshop with Tenex," run by Anthropic and Tenex, is the triage of one realistic week of security findings. Attendees work with Claude on three tasks: sorting the findings, ranking the ones that matter, and deciding who fixes what. All of the practice data used in the exercise is fictional.